The product owner of a wedding-speech assistant, which runs on a Claude 4.7 or later model, hears that the randomness settings are going away and asks whether every sample speech must be re-reviewed for a change in sampling.

For this app, sampling stays the same. A request on Claude API version `2026-10-21` cannot send `temperature`, `top_p`, or `top_k`, and it samples with their defaults, including a `temperature` of 1.0. That matches a `2023-06-01` request that leaves the three parameters out. Claude 4.7 and later models already accept only the defaults, so they sample as before.

The remaining job is to delete the parameters wherever they appear, since even a default value returns a 400 error. The answer would differ on a model such as Claude Sonnet 4.6, where a lowered `temperature` loses its effect.